Shoppers standing over a half-built bookcase ask a furniture retailer's app what to do next. The answer only shows up once Claude has finished all of it, so the Java developer added a fake typewriter animation that plays after the long wait.

Streaming removes the need to wait for the full response. The Anthropic Java SDK method for it is `messages().createStreaming(params)`, which delivers the response as "chunks" of type `RawMessageStreamEvent`. Each chunk can be processed on its own as soon as it arrives.

```java
AnthropicClient client = AnthropicOkHttpClient.fromEnv();

MessageCreateParams params = MessageCreateParams.builder()
    .maxTokens(1024L)
    .addUserMessage("How do I attach the back panel?")
    .model(Model.CLAUDE_OPUS_5_6)
    .build();

try (StreamResponse<RawMessageStreamEvent> streamResponse =
         client.messages().createStreaming(params)) {
    streamResponse.stream().forEach(chunk -> IO.println(chunk));
}
```

The request is built as a `MessageCreateParams`, the type that `messages().create(params)` also accepts.